A junior analyst at a research boutique has been told to start covering a company she has never followed. Her manager wants a spreadsheet showing where the business has been and where it could go under different outcomes, and she is unsure what can help with that stage.

Anthropic's anthropics/financial-services GitHub repository includes an equity-research vertical plugin with a skill called initiating-coverage. Task 2 of that skill, Financial Modeling, matches her assignment. It has Claude extract the company's historical financials and then build a comprehensive Excel financial model with projections and scenarios. The instructions proceed step by step, starting with a check that financial data is available and then the extraction of past statements. The repository says its agents draft analyst work product for review by a qualified professional and do not make investment recommendations, so her manager still signs off.